**Q: Anything to install on Linux machines before deploying the Claude Code HIPAA settings?**

Two things: bubblewrap and socat. The HIPAA settings example in the anthropics/claude-code repository lists installing them among the steps to complete before you deploy `settings-hipaa.json` as `managed-settings.json`.

The step applies to Linux and to WSL2. That brings Windows developers into it as well, because Claude Code's sandbox can't run on native Windows or WSL1, and the example has them run the terminal in WSL2 with the full settings file inside the distribution. Those WSL2 setups need bubblewrap and socat just as Linux computers do.